Kofi administers software for an architecture firm on a Claude Enterprise plan. Designers use Claude in PowerPoint and Word, and others use the Microsoft 365 connector. He expects to maintain two separate lists of Microsoft file tags that Claude should avoid, and he wonders who is allowed to create them.

He needs only one list. Sensitivity label blocking lets an organization choose Microsoft Purview sensitivity labels that Claude does not work with, and a single list covers both the add-ins (Claude for Excel, PowerPoint, Word, and Outlook) and the Microsoft 365 connector.

Owners and Primary Owners do the setup. They connect their Microsoft Entra tenant and choose the labels in Claude Organization settings. If Kofi holds neither role, an Owner or Primary Owner at the firm has to do it. In the add-ins, the list applies to members signed in with an account in that Claude organization.